**Q: How can I find out how much thread history my self-hosted Claude Managed Agents server will load into memory? I never configured anything for it.**

Look for the `event read limit` line in the server's startup log, which shows the value in effect. The setting behind it is `limits.max_event_read_bytes` (environment variable `CMA_LIMITS__MAX_EVENT_READ_BYTES`), the most bytes of one thread's events that the server reads into memory.

Because you left it alone, it has its default of `0`, which bases the limit on the container's memory limit. The number matters: if a turn reads a thread larger than the limit, the session ends permanently. Should you set an explicit value, use at least 1 MiB, and be aware that raising only this setting can make the server run out of memory.